**`exclude_deleted_users`: requirement and scope**

`exclude_deleted_users` removes deleted users' rows from results of the beta Usage and Cost Analytics API. It works only alongside `group_by[]=actor`; a request that lacks that grouping fails with a 400 error. Its reach is narrow. A row is dropped when its `actor` is a user marked `deleted: true`, and nothing else is touched. Rows belonging to other kinds of identity remain, as do rows with `actor: null`.